Kane CLI Agent Tests is a plugin in the Claude marketplace, listed at claude.com/marketplace/plugins/kane-cli-agent-tests. Its listing summarizes it as "Testing skills for your coding agent." According to that listing, the work has four parts: Claude reads the user's repository, proposes what to test, writes the tests that the user approves, and triages failures without weakening the checks that those tests make.